**Does Claude have to read a script's source before it can use it in an Agent Skill?**

*My helper is long and I'm worried it will eat the context window.*

No reading is required. An instruction file in an Agent Skill can reference a bundled executable script, and Claude can run it without loading the script's contents into context.

Take a PDF Skill containing `pdf/forms.md` and `pdf/extract_fields.py`. For PDFs with fillable form fields, `forms.md` tells Claude to run this from that file's directory:

```bash
python ./extract_fields.py <input.pdf> <fields.json>
```

Since the command runs from the directory holding `forms.md`, the path `./extract_fields.py` refers to `pdf/extract_fields.py`. That Python script extracts the form fields and stores them as JSON, and its source stays out of the context window.